Omar has just moved from web work to a team that builds Zoom session tools in C++ on Linux. He faces a folder full of guides and does not know which to read first.

The Zoom plugin's video-sdk/linux skill gives newcomers to the Zoom Video SDK a four-step learning path. It begins with the SDK Architecture Pattern, a universal 3-step pattern for any feature. Second comes the Session Join Pattern, which has complete working code to join a session. Third is Raw Data vs Canvas, marked critical because Linux has no Canvas API and offers raw data only. The path ends with Raw Video Capture, on capturing and processing YUV420 frames.

For later lookups, the skill points to a Singleton Hierarchy reference, described as a 5-level SDK navigation map. Omar starts with `concepts/sdk-architecture-pattern.md` and keeps `concepts/singleton-hierarchy.md` open beside it.